**Where to check MCP extension requirements**

A developer who needs the binding rules for Model Context Protocol (MCP) extensions should consult the current MCP specification together with its changelog. The accepted design for extensions is recorded separately, in a Final, Standards Track document that is not updated when the protocol changes later. That record is Peter Alexander's proposal "Extensions", dated 2025-01-21, filed as PR #2133 and numbered SEP-2133. It shows what was accepted at the time and may differ from the protocol as it stands now.